A technical writer has to leave the office in ten minutes with a long job unfinished. He wonders whether it stops when his laptop shuts, and whether the next piece of work will remember the terminology he chose last week.

In the redesigned Claude projects, in beta on Team and Enterprise plans, Claude runs work in threads, and the answer depends on the kind of thread. Every new thread gets a head start from the project's instructions. Cloud threads also draw on the project's memory, so they already know what has been decided, and they keep working after the user closes their laptop. For the writer, a cloud thread covers both worries. The instructions apply to all new threads, while Anthropic describes memory and continued work for cloud threads specifically.